**What replaces `ant models list --beta` in the new CLI?**

Use the `ant beta:models` commands. In version 2.0.0 of `ant`, the Claude command-line tool release that uses API version `2026-10-21`, the `--beta` flag has been taken off the `ant models` commands. The flag, which sends a beta header with the request, is available under `ant beta:models`:

```bash
# Before
ant models list --beta "$BETA"

# After
ant beta:models list --beta "$BETA"
```

Here `$BETA` is a shell variable holding the beta name. Search your scripts for `ant models` invocations that include `--beta` and change the command group on each, leaving the flag itself as written.